**My job lists local sessions through the Compliance API in small batches spread over three days. No errors so far. Anything to worry about?**

Yes, and it won't surface as a rejected token. The local session list continues to accept an older `page` token, but it re-evaluates that token against the current retention boundary, and sessions can be skipped as a result. A successful response is therefore no proof that your listing is complete. Restructure the job so that each walk, meaning one pass through the list's pages, completes within 24 hours. On this endpoint the walk ends when `next_page` is `null`.